A Claude Free, Pro or Max user who does not want location data used to enhance features like web search can turn that use off, and the place to do so is the privacy dashboard. One limit remains after the change: Anthropic still infers location at the country/region level for security and anti-abuse purposes, and this mandatory use has no toggle.